The supported-model list for Claude Managed Agents (beta), the managed harness for autonomous Claude agents, spans five families.

| Family | Model IDs |
| --- | --- |
| Haiku | `claude-haiku-5-5`, `claude-haiku-4-5-20251001` |
| Sonnet | `claude-sonnet-5-6`, `claude-sonnet-5-5`, `claude-sonnet-5`, `claude-sonnet-4-6` |
| Opus | `claude-opus-5-6`, `claude-opus-5-5`, `claude-opus-5`, `claude-opus-4-8`, `claude-opus-4-7`, `claude-opus-4-6`, `claude-opus-4-5-20251101` |
| Mythos | `claude-mythos-5-2`, `claude-mythos-5-1`, `claude-mythos-5`, `claude-mythos-preview` |
| Fable | `claude-fable-5-2`, `claude-fable-5-1`, `claude-fable-5` |

The model is one part of an agent's definition.